**Q: Half my team is still on Terraform 1.10. What's the actual reason we'd have to upgrade for Anthropic's provider?**

Write-only secrets are the reason. The Anthropic Terraform provider, published as `anthropics/anthropic` and currently in beta, relies on Terraform 1.11 or later for write-only secrets, so 1.11 is the minimum version to use with it. Terraform 1.10 falls just short of that. Move everyone who runs the configuration, along with any pipeline that runs it, to 1.11 or a later release. While you are aligning the tooling, pin the provider version in the root module's `required_providers` entry and commit `.terraform.lock.hcl`, since a beta provider can make breaking changes.